**Worked example: finding biking.mp4 through MCP roots**

This example follows one request through a Model Context Protocol (MCP) server that uses roots, which are the files and folders on the user's local machine that the server has been granted access to. The server has a `convert_video` tool that converts .mp4 to .mov and needs a file path. The video sits at `Movies/Sports/biking.mp4`.

The user writes, "Convert biking.mp4 to mov format." With no roots in place, Claude would have only the bare filename to hand to `convert_video`, because searching the entire file system for the video is not something it can do.

**Case 1: Movies is an approved root.**

1. The user asks for the conversion, naming only the file.
2. Claude calls `list_roots` and learns which directories it can access.
3. Claude calls `read_dir` on those accessible directories until it finds `biking.mp4`.
4. Claude calls `convert_video` with the full path.

These steps happen automatically, and the user never supplies a path.

**Case 2: Desktop is the only approved root.**

Now the video lies outside the granted area, as does anything in Documents or Downloads. The server is not to touch those locations. If Claude attempts to access the file in Movies and the server enforces its roots, the attempt returns an error, and Claude can tell the user that the file isn't accessible from the current server configuration.

Case 2 ends in an error only when the developer has written a path check into the server. Root restrictions are not enforced automatically by the MCP SDK.